`system`, the top-level request field in the Claude Messages API, stays available when a request also contains mid-conversation system messages, which are `"role": "system"` entries in `messages` on supported models such as Claude Opus 5.6. The two have different jobs. Instructions that cover the whole conversation belong in `system`. The in-history form should be kept for instructions that become relevant only later, or for those that have to be added without invalidating the cached prefix, meaning the opening part of the request that prompt caching reuses.